**Getting parameter validation in a Python MCP server**

Arguments passed to an MCP tool can be validated automatically in version 1 of the MCP Python SDK. A developer only has to annotate each parameter of the tool function with its expected type. A document-editing tool, for instance, marks its parameters as strings:

```python
doc_id: str = Field(description="Id of the document that will be edited"),
new_str: str = Field(description="The new text to insert in place of the old text.")
```

The feature at work is the standard Python type hint, here `: str`, used alongside `Field` from pydantic.